**What is TinyFish in the Claude marketplace?**

TinyFish is a plugin listed in the Claude marketplace at claude.com/marketplace/plugins/tinyfish-connector. It gives Claude a cloud browser and a web agent, which is an automated agent that operates websites, so that Claude can search, read, and operate the live web. The listing describes its coverage as browser automation, web scraping, web search and fetch. In practice that includes automating websites, logging in to portals, submitting forms, monitoring pages for changes, and scraping social media, listings, prices and reviews.